**My `medium` run on the Claude API shows far more cache reads than my `low` run. Can I still compare total cost?**

With caution. First check how you ran it: all sample requests should finish at one effort setting before the next setting begins, in the same stable order each time and in a separate session per level. That sequencing is what makes cache reads comparable between settings. If you did that and the cache meters (the usage counts for cached tokens) still differ materially, part of the cost gap comes from caching and can't be credited to effort. State the discrepancy in your report, and lean on output-side cost when deciding which setting is cheaper.